**Planning secret storage for a self-hosted Claude Managed Agents server**

A self-hosted Claude Managed Agents server keeps the secrets of vault credentials in its database unless the settings file has a `secret_store` section. When that section is present, each new credential's secret goes to an external secret manager under a reserved name prefix, and the database holds a reference to it. Three consequences deserve thought before the first credential is created.

First, the settings are effectively permanent. Secrets written earlier become unreachable to the server if the `secret_store` section is deleted, if `address` is aimed at a different Vault, or if any of `type`, `prefix`, `region`, `project`, `vault_url`, `mount`, or `namespace` gets a new value. Of those, `mount` and `namespace` are optional and belong to HashiCorp Vault. Only a return to the earlier values makes the secrets reachable again.

```yaml
secret_store:
  type: aws_secrets_manager
  region: us-east-1
  prefix: cma-server/prod/
```

In this example, editing either `us-east-1` or `cma-server/prod/` cuts the server off from everything that it stored under the original values.

Second, the prefix is a single access boundary. One identity can read all of it, so two groups that must stay out of each other's credentials need separate deployments. Each deployment gets a prefix or key vault of its own and a distinct identity.

Third, where a secret is stored is a separate matter from how it is used. An environment variable credential lets an agent's commands call a service while the sandbox sees just a placeholder, and the egress gateway substitutes the true value in requests to the hosts named in that credential. The gateway is a proxy called `cma-egress`, shipped in the release archive, which sits between sandboxes and the internet. It starts out disabled, and the server accepts credentials of this type only once it is turned on.